**Dropping the Docker plan for a podcast research tool**

A solo developer's podcast research tool needs Claude to search dozens of episode transcripts in one script. The to-do list has grown to include a sandbox, a Python image and a message bridge, none of which the developer cares to own.

Anthropic-managed programmatic tool calling replaces that list. It is a managed version of sandboxed execution, with an opinionated Python environment tuned for Claude; Anthropic handles container management, code execution and secure tool call communication. It is safe and secure by default and is enabled with a tool definition.

Pick it when there is no need to run your own environment and the platform and model are supported, for example Claude Opus 5.5 on the Claude API, with code execution tool version `code_execution_20260120` or later. Claude Haiku 4.5 doesn't support it, and it is not available in Managed Agents.